A computer science student is building a class project on SingleStore and wants a copy of the database running on his own laptop while he develops. He has Docker installed but hasn't run this database in it before.

The SingleStore plugin for Claude Code has a slash command aimed at this setup:

```
/singlestore-local
```

The `/singlestore-local` command explains how to run SingleStore Free in Docker for local development. Its stated job is to explain, so what the student should expect is an explanation of how to run it. The edition it covers is SingleStore Free, and the purpose is local development.

Should the project later need hosting, the same plugin's `singlestore-cloud-deploy` skill is meant for users who want to migrate from a local SingleStore or deploy SingleStore to the cloud.